**Q: The Compliance API says `Local session not found.` Can I tell from the response why?**

The response won't tell you. Local sessions are sessions that run on users' machines, and both of these endpoints return that single 404 `not_found_error` message whatever the cause:

```text
GET /v1/compliance/apps/sessions/local/{session_id}
GET /v1/compliance/apps/sessions/local/{session_id}/messages
```

Four situations produce it:

- The session isn't in an organization your key can read, which includes IDs belonging to another parent organization.
- The session never existed.
- Zero data retention is in effect for the session.
- All of the session's activity has aged past the retention period that applies to the organization that ran it.

Check the ID against `GET /v1/compliance/apps/sessions/local` as your next step.